**How to open a new matter with the employment-legal plugin**

These steps use the matter-workspace skill of the `employment-legal` plugin in Anthropic's claude-for-legal repository, with matter workspaces enabled. A matter workspace keeps one engagement's context separate from the others.

1. **Pick a slug.** The slug is the matter's folder name, written in lowercase with hyphens, such as `zenith-renewal`.

2. **Run the command.**

```
/employment-legal:matter-workspace new zenith-renewal
```

The skill tells Claude to confirm that the slug is absent from both `matters/<slug>/` and `matters/_archived/<slug>/`, and to ask for a different slug if it has been used. Should a slug be reused across archived and active matters, the archived matter is preserved under `_archived/<slug>/`.

3. **Answer the intake interview.** It has seven items:
   - Client: the party represented, or the internal business unit if in-house.
   - Counterparty, of which there may be several.
   - Matter type.
   - Confidentiality level: standard, heightened or clean-team. Heightened prompts extra care in cross-matter settings.
   - Key facts, in 2–5 sentences covering what the matter is about, the stakeholders and what is at stake.
   - Matter-specific overrides to the practice playbook.
   - Related matters, given as the slugs of connected matters.

4. **Review the files.** `matter.md` is written from a template, `history.md` is seeded with a single "Opened" entry, and `notes.md` is created empty.

5. **Decide whether to switch.** Creating a matter does not make it active. Claude is instructed not to auto-switch and to ask instead whether you want to, offering `/employment-legal:matter-workspace switch <slug>`.